Rakuten's end state for its work with AI agents was described by Yusuke Kaji, the company's General Manager of AI for Business, as simple: "Rakuten becomes an entity that lowers the cost of innovation so we can accelerate our contribution to society." He gave this answer when Anthropic asked, in a Q&A about Claude Managed Agents, what the company is building towards.